An architecture firm's IT lead has workstations with very sharp monitors and an agent that must press the right spot on screenshots that get shrunk a great deal. She assumes the model that reasons best will also aim best, and wants to check before choosing between Claude Opus 4.6 and Claude Sonnet 4.6.

Anthropic's internal testing, reported in its May 13, 2026 guide "Best practices for computer and browser use with Claude," found otherwise. Sonnet 4.6 tended to be more mechanically precise at clicking, meaning better spatial accuracy and fewer near misses, while Opus 4.6 brought stronger reasoning. Sonnet 4.6 was also more robust than Opus 4.6 when source images, such as captures at 4K or above, required heavy downscaling. Between those two models, that finding favors Sonnet 4.6 for her heavily shrunk screenshots. Anthropic notes that its findings come from internal experimentation and may be updated.